"How can I make what's already here more of a piece of art?" is the question Claude is told to put to itself at a particular moment in polishing a design. The trigger is an impulse to call a new function or to draw a new shape during refinement, and the instruction is to stop and ask this in place of acting on the impulse. Anthropic's canvas-design skill, published in the GitHub repository anthropics/skills, sets out this rule in its "FINAL STEP".